Late on a deal night, a banker notices that the long list of citations at the bottom of a slide runs past the right edge and gets cut off. Some of the firm's templates are widescreen and others use the older, squarer shape.

The pitch-deck skill in the Pitch Agent plugin of Anthropic's financial-services repository lists content overflow as a common failure. Its solution is to set explicit box widths. For footnote boxes it gives two figures: 32.5cm on 16:9 slides and 24cm on 4:3 slides. The banker would set the widescreen footnote box to 32.5cm and the box on a 4:3 slide to 24cm. These widths support one of the skill's non-negotiable requirements, that all content must stay within the slide edges.